Two colleagues test the same prototype, each running it on their own computer under a name like `tools.localhost` over plain HTTP. Claude Code signs in for Anneke, but Bashir is told it is refusing to send credentials to a non-https token endpoint.

Their Claude Code versions explain the difference. The prototype is an MCP server using OAuth, and the token endpoint is where Claude Code requests the server's token. Before v2.1.348, Claude Code refused to send that request to an `http://` token endpoint at `*.localhost`. From v2.1.348, on the v2 MCP runtime, `*.localhost` is exempt from the default HTTPS requirement along with `localhost`, `127.0.0.1`, and `::1`.

Bashir runs a version older than v2.1.348. Moving to v2.1.348 or later removes the refusal for his address, and serving the token endpoint over HTTPS satisfies the requirement as well.